**`limited` appears twice**

`limited` networking is recommended at two separate levels of Claude Managed Agents (beta). On the environment, it is the value of `networking.type`, and the host list names only what the agent needs. On an environment variable credential in a vault, it applies to that credential's own `networking` setting, and the list names only the hosts the key is for. The same credential has an `injection_location` setting, which should be request headers only.